**What exactly did Jamf build with Claude Cowork?**

Jamf built a Claude Cowork skill for its performance review process. That process lives in a spreadsheet with seven competency facets and branching logic by level and role, a structure that Anthropic's guide "Deploying Claude across your organization" describes as making perfect sense to the HR team and almost nobody else. The skill turns the spreadsheet into a guided, interactive experience. It asks the manager the right questions, applies the right rubric for the role, and then produces the review.